**Test plan: token behavior in an app that signs users in with Claude**

Scope: an app requesting only sign-in scopes through signing in with Claude, a Beta Service whose behavior can change and which might not suit production use. A sign-in connection is the lasting link that Anthropic creates when a user approves offline access. Start with a test user who already has one.

**Test 1: repeat sign-in with offline access.** Expect the same connection ID, now carrying the new scopes. The earlier tokens have ended, so verify that the app overwrote its stored refresh token and holds only the newest one.

**Test 2: repeat sign-in without offline access.** Expect no change to the connection or to its tokens. The stored refresh token should be left alone.

**Test 3: unlink from the app.** Send the newest refresh token as `token` to `https://auth.claude.com/v1/oauth/revoke`. Pass only if the connection's ID is listed:

```json
{
  "revoked_connection_ids": ["ocon_01HV9Z"]
}
```

**Test 4: empty list.** Feed the app a successful response whose `revoked_connection_ids` is empty. The app must not report an unlink. The connection might have ended already, or the token might not meet the sign-in revocation rules. Confirm that the app points to a fallback when the link may still be active: the Claude Console, or the user unlinking on claude.ai.

**Test 5: cutoff timing.** After an unlink, the refresh token fails at once. Do not assert the same for the others. The access token may work for a few minutes more, and the ID token is valid until 10 minutes after it was issued.

**Test 6: returning user.** Sign the unlinked user in again. The sign-in succeeds and `sub` is unchanged. Add that `sub` to the app's own block list and confirm that the app refuses the user.